**My Claude Code marketplace looks stale. I figured I'd remove it and add it back to get a clean copy. Harmless, right?**

It can cost you your plugins. Once `claude plugin marketplace remove` takes a marketplace out of the last settings scope that declares it, Claude Code wipes the marketplace's cache and uninstalls every plugin you installed from there. The options, secrets and data those plugins had saved are deleted too, wherever Claude Code is able to delete them.

For a refresh that leaves your plugins installed, use the update subcommand:

```bash
claude plugin marketplace update your-marketplace
```

It pulls new plugins and versions from the marketplace's source.